The Code Review Plugin's README addresses reviews that take too long on large pull requests. It says this is normal for large changes: the plugin runs 4 independent agents in parallel, and the README credits them with ensuring thoroughness. Its suggested remedy is to consider splitting large pull requests into smaller ones. The plugin is part of Anthropic's claude-plugins-official repository.